**Per-namespace federation rules and Anthropic service accounts**

A per-namespace federation rule is the recommended layout when workloads in more than one Kubernetes namespace use Workload Identity Federation (WIF) to reach the Claude API. Each namespace receives a distinct rule and a distinct Anthropic service account, which the rule names in `target.service_account_id`. Widening a single rule to span the namespaces is the pattern to avoid. A cluster with `search` and `support` namespaces would have two rules and two Anthropic service accounts.